The beta header `managed-agents-2026-04-01` is required for working with session threads in Claude Managed Agents. A session thread is the place where a single agent of a multiagent session does its work. The feature is offered on the Claude API, Amazon Bedrock, Claude Platform on AWS, and Claude Models on Google Cloud (Anthropic managed), and its status is beta on each of those four platforms.